**Worked example: a cacheable document search in the Java SDK**

A developer uses the beta tool runner in the Claude Java SDK with Claude Opus 5.6 (`Model.CLAUDE_OPUS_5_6`). The tool runner executes tools on Claude's behalf and sends the results back. The search tool returns a long document, and large outputs like this are where `cache_control` is particularly useful, because prompt caching keeps them for subsequent API calls.

The input is described by a class. `@JsonClassDescription` annotates the class and `@JsonPropertyDescription` annotates each field. `BetaRunnableTool.of` pairs that class with a lambda that does the work.

```java
@JsonClassDescription("Search documents for relevant information")
static class SearchDocuments {
    @JsonPropertyDescription("Search query")
    public String query;
}

BetaRunnableTool searchDocuments = BetaRunnableTool.of(SearchDocuments.class, input -> {
    String largeResult = "..."; // a long document worth caching
    return BetaToolResultBlockParam.Content.ofBlocks(List.of(
        BetaToolResultBlockParam.Content.Block.ofText(
            BetaTextBlockParam.builder()
                .text(largeResult)
                .cacheControl(BetaCacheControlEphemeral.builder().build())
                .build())));
});
```

The lambda returns `ofBlocks()` content where a plain answer would use `ofString()`. The Java runner does not yet support `cache_control` on the outer `tool_result` block, the wrapper that carries a tool's output to Claude, so the example sets `cacheControl` on the text block inside it.

Next, the tool is registered through `.addTool()` on the `MessageCreateParams` handed to `toolRunner`. The returned `BetaToolRunner` works in an enhanced `for` loop that yields `BetaMessage` objects.

```java
void main() {
    AnthropicClient client = AnthropicOkHttpClient.fromEnv();

    BetaToolRunner runner = client.beta()
        .messages()
        .toolRunner(MessageCreateParams.builder()
            .model(Model.CLAUDE_OPUS_5_6)
            .maxTokens(1024)
            .addUserMessage("Search for information about the climate of San Francisco")
            .addTool(searchDocuments)
            .build());

    for (BetaMessage message : runner) {
        IO.println(message);
    }
}
```

The loop body only prints, since the cache marker is already set inside the tool.